**Can Claude make something I can actually click around in to study, or does it only explain things in text?**

It can build the tool itself. From a prompt, Claude can create interactive learning tools that let you work with the material directly, such as an anatomy explorer, a set of chemistry diagrams or a historical timeline. How sophisticated the result is depends on how precise your prompt is. Claude builds from what you pin down, so a request that names the data to use, what should happen on hover and click, and the visual style you expect produces a tool in which each of those choices appears.